A tutoring marketplace employs one backend developer, who has a week to let Claude reach the internal lesson-booking tool. He would rather spend that week on the tool than on generating keys and signing certificates by hand.

Among the three certificate options for MCP tunnels in Claude Enterprise, the setup token hands the most work to the setup component of the tunnel stack, the software he deploys. That component creates the certificate authority (CA), adds it, and issues and renews the server certificate for the stack's proxy. The CA key is held in the deployment.

The option suits him provided that the deployment can be given a setup token and access to `api.anthropic.com`, the CA key may stay in the deployment, he isn't using `kubectl apply` or Kustomize, and no other cluster must share the CA. One chore remains his: replacing the CA in time.